A repository that defines its own agent under a built-in agent's name, `Explore` for example, should rename that agent if it runs on Claude Code's self-hosted runner. In sessions lacking workspace trust, the repository's version is disregarded, and so are the tool limits and turn limits it sets. Anthropic marked this as a breaking change in Claude Code 2.1.349.